**My script chokes on some PDFs. Does Anthropic's PDF skill have any troubleshooting help?**

It does. The PDF skill's advanced reference, `skills/pdf/REFERENCE.md` in Anthropic's anthropics/skills GitHub repository, has a part titled "Troubleshooting Common Issues" that covers three problems. Encrypted PDFs, meaning password-protected files, are handled with the Python library pypdf. Corrupted PDFs are checked and repaired with the command-line tool qpdf. Text extraction issues with scanned PDFs are handled by falling back to OCR (optical character recognition, which reads text from images), using pdf2image and pytesseract. Work out whether your failing file is locked, damaged or scanned, and one of those three short code examples will match it.